Until now, a technical writer's agent has only read from an authenticated API, and today it asks to write to that same API with the same tool. The request lands in review, and he wants to know what he is being asked to decide.

NVIDIA OpenShell's prover, which checks every proposed policy change, labels this `capability_expansion`. The OpenShell v0.1.2 policy advisor guide in anthropics/claude-quickstarts defines it as a proposal that adds a new HTTP method on a (binary, host, port) that already had credentialed reach. Mutating methods (PUT, POST, PATCH, DELETE) are typical sources of the finding. The reviewer sees exactly which method was added and decides whether it is part of the agent's task. Because any finding blocks auto-approval, the change waits for him even when `proposal_approval_mode` is `auto`.